Turning a webinar into short clips for TikTok, Instagram, or YouTube, reducing an interview to its best moments, and cleaning up a podcast episode are all jobs a user can request by describing them to Claude. The material can come from a file, from a link, or from recordings in a Descript drive. This way of working belongs to the Descript plugin, which the Claude marketplace lists as a video and podcast editor directed from Claude.